**Where to find advice on delays, validation, and logging for a web agent**

Someone writing code that runs Claude's webpage actions may need advice on action delays, on validating actions, on logging, on handling screenshot history, or on prompting for better model performance. Anthropic's guidance for the computer use tool, which gives Claude a full desktop, covers these subjects. The same recommendations hold for executors, meaning the application code that performs each call, built for the browser use tool on the Claude API, `browser_toolset_20260801`.